**What's step one on the AWS side before my code can reach Claude through Bedrock's `InvokeModel` or `Converse` APIs?**

Request access to the models. Open the AWS Console, go to Bedrock > Model Access, and ask for access to Anthropic models. The `bedrock-runtime` endpoint, which serves the `InvokeModel` and `Converse` APIs, is what you call after that.

Check your region as well, because Anthropic model availability on Amazon Bedrock differs from one AWS region to the next. Finding a Claude model in one region doesn't tell you that another region offers it. AWS keeps the latest information in its documentation on model availability by region, so look up the model and region pair you intend to deploy with.